Marta administers several organizations that use the Claude API. She wants one list of every case that Anthropic has sent about flagged messages, and she has been copying details into a spreadsheet one organization at a time.

The Claude API has a beta endpoint for this, List Review Cases: `GET /v1/compliance/review/cases`. It lists the compliance review cases of every organization that the API key can reach, so she doesn't need a separate query for each one. Results come newest first by default, which puts the most recently sent cases at the top.

An Admin API key with the `read:compliance_review_cases` scope can call the endpoint. Marta puts such a key in `ANTHROPIC_API_KEY` and runs:

```bash
curl https://api.anthropic.com/v1/compliance/review/cases \
    -H 'anthropic-version: 2026-10-21' \
    -H "Authorization: Bearer $ANTHROPIC_API_KEY"
```

The cases arrive in the response's `data` array.